A ticket-resale marketplace throttles its own traffic with a counter that ticks once for each backup answer. On busy concert nights, the backup model's per-minute allowance is used up sooner than the counter predicts.

One rule of server-side fallback can explain the gap. Server-side fallback is the Claude API's way of retrying a refused request on another model. On a fast mode request (`speed: "fast"`), an entry with no `speed` runs fast where that's available and has room, and otherwise runs at standard speed. When an attempt is refused at fast speed and then runs at standard speed, it is counted as two requests against that model's requests-per-minute limit.

The marketplace's counter should therefore allow two requests for such an attempt, charged to the fallback model's limit. An entry set to `"standard"` runs at standard speed instead of trying for fast.